**Q: The Zoom plugin's rivet-sdk skill only points to crawled doc pages, with no actual code repos. Right?**

No. The rivet-sdk skill belongs to the partner-built Zoom plugin for Claude, in Anthropic's knowledge-work-plugins GitHub repository. Its source map, the reference file that records the material behind the skill, has a separate heading, "External Validation Repos", after the list of crawled docs. Four repositories appear there:

- `zoom/rivet-javascript-sample`
- `zoom/isv-rivet-starter`
- `zoom/Rivet-Server-Sample`
- `zoom/rivet-javascript`

All four names begin with `zoom/`. Two are easy to confuse: `zoom/rivet-javascript` and `zoom/rivet-javascript-sample` are separate entries. Only `zoom/Rivet-Server-Sample` is written with capital letters.